**Letting Claude draft a feedback report after a problem**

After something goes wrong in a Claude Code session, the user does not have to write a report from scratch. Starting with version 2.1.247 (August 26, 2026), Claude could prepare a draft, leaving the review and the sending to the user in `/feedback`. Anyone who preferred no drafts could disable them through the `feedbackDrafts` setting. The tool that produced them was named `SendFeedback`.